When an organization has no team dedicated to Claude Code, Anthropic says the minimum viable arrangement is to give ownership of the configuration to a single individual. That individual can decide on settings, permissions policy, the plugin marketplace and CLAUDE.md conventions (CLAUDE.md being the file of project context that Claude loads every session), and carries the duty of keeping them up to date. Anthropic's May 14, 2026 article on large codebases calls this owner a DRI.